**Q: In the Zoom Plugin's Node.js client example, how is the host chosen once the token arrives, and what happens when a call fails?**

The `getZoomClient` example in the Zoom Plugin's API Architecture reference checks the parsed token response, `tokenData`, for `api_url`, the field that indicates the user's data region. When it is present, the base URL is that value plus `/v2`; otherwise the client falls back to the global address:

```javascript
const baseUrl = tokenData.api_url
  ? `${tokenData.api_url}/v2`
  : 'https://api.zoom.us/v2';
```

API calls carry the access token in an `Authorization: Bearer` header and send their bodies as JSON. If a response is not OK, the client throws an error containing the HTTP status and the response's `message`:

```javascript
if (!res.ok) {
  const err = await res.json();
  throw new Error(`Zoom API ${res.status}: ${err.message}`);
}
```